Every outage at Mei's hosting company gets a fresh public Slack channel such as `inc-db-latency`. Step three of her on-call checklist reads "invite Claude," and at 3 a.m. people skip it.

Claude Tag's **Auto-join channels** table removes that step. An Owner of the Claude organization opens the **Advanced** tab of the **Slack** page or a workspace's page under **Claude's access > Channels** and adds `inc-*` with **Add pattern**. Claude then joins a public channel whose name matches when the channel is created or renamed, provided the **Enable Claude Tag** switch covering that channel is on.

Two cases still need a manual invite. Private channels aren't auto-joined, so a private incident channel needs someone to invite Claude. The incident channels that already exist also need an invite in the usual way.